**`server.registerTool` in the TypeScript MCP SDK**

`server.registerTool` adds a tool, a function that an LLM can call, to an `McpServer` in the TypeScript SDK for the Model Context Protocol (MCP). It takes the tool's name, a configuration object and an async handler. In the weather server example, the configuration sets `title`, `annotations`, `description`, `inputSchema` and `outputSchema`. Below, `weatherToolAnnotations` is an object of hints for hosts and `forecastOutputSchema` describes the returned data.

```typescript
server.registerTool(
  "get_forecast",
  {
    title: "Get Weather Forecast",
    annotations: weatherToolAnnotations,
    description: "Get weather forecast for a location.",
    inputSchema: z.object({
      latitude: z.number().min(-90).max(90).describe("Latitude of the location"),
      longitude: z.number().min(-180).max(180).describe("Longitude of the location"),
    }),
    outputSchema: forecastOutputSchema,
  },
  async ({ latitude, longitude }) => {
    // ...
  },
);
```